`host`, `from`, `recipients` and `username` are keys of the `mail` block, which tells a self-hosted Claude Managed Agents server how to send email:

```yaml
mail:
  host: smtp.example.com
  from: cma-server@example.com
  recipients:
    - alerts@example.com
  username: mailer
```

The password isn't among them. It goes in the server's environment as `CMA_MAIL__PASSWORD`. When the SMTP server needs no sign-in, delete the `username` line and leave the password unset.